**Q: My `send_invoice` custom tool fired twice after my worker restarted. I was tracking started calls in a Python `set`. Claude Managed Agents session, async tools enabled. What should I track, and where?**

An in-memory set disappears with the process, so it can't help after a restart. Use storage that survives your client, such as a database table, and write to it at two points: the call's event ID before you start the tool, and the tool's result before you send it. Check that record ahead of every start. Repeats are expected with async tools, because more than one idle event can list the same call, including a call you have already begun. Seeing a call listed again is not a request to run it again.